**How much of a fund does AngelList claim to cover, and why does that matter for its Claude plugin?**

AngelList's listing in the Claude marketplace claims that AngelList runs more of a fund's operations than any other platform. It names six areas: formation, banking, capital calls, distributions, taxes and reporting. The listing also calls AngelList "the system of record your fund already runs on," meaning the place where the fund's authoritative records are kept. The link to the plugin is that AngelList MCP, which the plugin is built on, is said to make all of it queryable from wherever you work. The comparison with other platforms is AngelList's own claim.